**Briefing: control and trust in Qonto's Claude-powered agents**

**Context.** Qonto is a financial institution whose AI agents touch real money in customers' accounts. This briefing summarizes how it handles control, as told in Anthropic's customer case study.

**Provider level.** Sophie Cornay, Business Unit Manager of Qonto's AI Lab, said the company must work with compliant providers because it is a financial institution: "Security is the foundational layer, and then it's about performance." Access to Claude ran through Amazon Bedrock, and compliance with GDPR and the EU AI Act was handled at the provider level.

**Product level.** User confirmation is required for any action with a financial or customer relationship impact. The review screen is limited to what a person needs in order to approve a transfer or judge whether an insight's data is accurate. For the most sensitive use cases, the architecture places deterministic checks beside the model.

**Stated principle.** "Regulation is our moat," Cornay said. In her account, the agent can prepare, recommend and give insights, but the user makes the decision. She added that "AI doesn't reduce responsibility, it changes where it sits."

**What customers did.** Qonto reported that customers delegated transfers as large as €100,000 to its agents, with the final approval always theirs by design. One customer had 500-plus monthly invoices generated in a single batch. Users also never had to learn the platform first, and Allison Pianpanya, Staff Product Marketing Manager for the AI Lab, said the onboarding barrier "is disappearing entirely."